# Worked example: listing Message Batches with the Anthropic Python SDK

A developer has submitted many Message Batches (groups of Messages API requests) and wants a full list. List methods in the Claude API are paginated, so results arrive in pages. The Anthropic Python SDK offers three ways to read them.

**Let the SDK fetch the pages.** A plain `for` loop walks every item on every page and requests further pages when they are needed:

```python
from anthropic import Anthropic

client = Anthropic()

all_batches = []
for batch in client.messages.batches.list(limit=20):
    all_batches.append(batch)
```

The async client, `AsyncAnthropic`, does the same with `async for batch in client.messages.batches.list(limit=20):` inside an async function.

**Step through pages by hand.** Keeping the return value gives a page object with three navigation methods:

```python
first_page = client.messages.batches.list(limit=20)

if first_page.has_next_page():
    print(first_page.next_page_info())
    next_page = first_page.get_next_page()
    print(len(next_page.data))
```

`.has_next_page()` reports whether more results exist, `.next_page_info()` returns the details for fetching them, and `.get_next_page()` performs the fetch. Async code puts `await` before both the `list()` call and `get_next_page()`.

**Read one page's contents.** When the first page is enough, use its attributes:

```python
print(f"next page cursor: {first_page.last_id}")
for batch in first_page.data:
    print(batch.id)
```

The items of the page live in `data`, and `last_id` is the cursor for the following page. For the developer's goal of a complete list, the first approach needs the least code.